Monday morning brings bad news to a bookstore chain: the folder holding the certificates for its stock-lookup assistant's connection has vanished entirely from the server. The developer's first question should be whether a current backup exists.

For a Claude Enterprise MCP tunnel on Docker Compose, that folder is `data/`, and the backup decides how to recover after all of it is lost.

With a current backup, there are three steps:

1. Restore `data/` with the same owner and mode.
2. Update the server certificate, because the restored one can be expired.
3. Create both containers again.

Without a current backup, the directory is rebuilt instead. That path begins with `sudo install -d -m 0700 -o 65532 -g 65532 data` in the deployment directory, then stores the connect token again and puts the certificates back before the containers are created.